**The `Anthropic::Errors` module in Ruby**

`Anthropic::Errors` is where the Anthropic Ruby SDK defines its errors for Claude API HTTP statuses. `BadRequestError` signals 400, `AuthenticationError` 401, `PermissionDeniedError` 403, `NotFoundError` 404, `ConflictError` 409, `ContentTooLargeError` 413, `UnprocessableEntityError` 422, and `RateLimitError` 429. `GatewayTimeoutError` signals 504 and `OverloadedError` signals 529. `InternalServerError` rescues every 5xx, those two statuses included, so it belongs after them.

```ruby
begin
  # call the Claude API
rescue Anthropic::Errors::GatewayTimeoutError => e
  # 504
rescue Anthropic::Errors::InternalServerError => e
  # any other 5xx
end
```